# Worked Example: A "Renewal prep" Plugin in Claude Cowork

Anthropic's Claude Cowork product guide uses a hypothetical case to show what a plugin changes. A person runs customer success, and every renewal call is preceded by the same preparation:

1. Pull the account from Salesforce.
2. Check recent Zendesk tickets.
3. Skim the last three Gong calls.
4. Put a briefing in a Google Doc.

With no plugin, this person explains the sequence to Claude each time. With a "Renewal prep" plugin installed, the person types a slash command followed by the account name:

```
/prep-renewal Acme Corp
```

Claude then runs the whole chain. The connectors are already wired up, the format is already defined, and the briefing lands in the right folder.

**Why this task suits a plugin.** The guide lists three signals of a good fit: re-explaining the same workflow every session, a task that touches several tools in sequence, and a team "right way" of working that Claude should follow consistently. Renewal preparation is repeated before every call, crosses four tools in order, and follows a fixed routine.

**What the plugin supplies.** A plugin is a pre-built toolkit for a role or workflow, and installing it gives Claude the vocabulary, steps, and expected outputs of that workflow. Its connectors are the MCP integrations it depends on, which for plugins in general may be Salesforce, Asana, Slack, or internal tools. They arrive bundled, so the user neither hunts for them nor sets them up one at a time.